**Q: I skimmed the tool names for the Planning Center connection to Claude and thought only two of them were "create" tools. Did I miss any?**

You counted correctly. Of the 24 tools named in the Planning Center listing in the Claude marketplace, exactly two have names ending in `_create`. They are `people_form_submissions_create` and `people_notes_create`. Both belong to the `people_` family, and each appears alongside a tool with the same name minus the suffix: `people_form_submissions` and `people_notes`. None of the five `groups_` tools has a name ending in `_create`, and neither do the list, workflow or field tools, such as `people_lists`, `people_workflow_cards` and `people_field_data`.